A pharmacy-inventory startup has a feature in which Claude explains reorder suggestions to store managers. Months ago the developer found a setting that gave good explanations without wasting tokens. A newer Claude model is now going into production, and the plan is to copy the old value across unchanged.

That setting is effort, the Claude API option that controls how many tokens Claude spends on a response. Copying it is unreliable because each Claude model is calibrated differently, so `medium` on the old model is not a tested choice on the new one.

The fix is an effort sweep: send the same prompt at each level the new model supports, changing only `effort` in `output_config`, then compare output tokens, thinking tokens and time. Use real reorder requests as prompts and read the answers. Run the sweep again whenever the explanation route itself is being tuned.